**The Harness Changes panel shows no diff for my `v1`. What's missing? The eval was built with `/claude-api build-eval`.**

Check for `change.patch` in the `v1/` directory. Each non-baseline variant, meaning each evaluated version of your Claude app after `baseline`, should contain it. The file is a unified diff of the harness files you edited for that variant, such as a prompt or a tool's code.

Cut the diff against the real source paths in your project. When `change.patch` is absent, the report's Harness Changes panel has no diff view. The report builder raises no error about it, so a successful build doesn't confirm that the patch was there.